**Does Canto's CEO think higher profits from AI agents mean cutting back on product investment?**

No, he argues the two can go together. Wain Kellum, CEO of the digital asset management company Canto, told Anthropic in a "Voice of the CEO" interview that every company he has been part of needed to become more profitable as it scaled. What he sees as possible now, especially as agents get smarter and more autonomous, is a level of profitability at scale that didn't seem realistic before, reached while still investing heavily in product innovation. This is Kellum's view, given while Canto was midstream in moving to Claude-based agents.